**Q: My team has side questions about biomarkers and how outcomes change over time. Where would the clinical-trial-protocol skill in Anthropic's life-sciences repository put them, and how much weight do they carry?**

Both belong in section 9.4.9, Exploratory Analyses, which generates hypotheses for future studies. These analyses are neither powered nor adjusted for multiplicity (testing many questions at once), so results are interpreted with caution and the risk of false positives is acknowledged. The skill lists six kinds:

- exploratory endpoints
- correlations between biomarkers and efficacy endpoints, using Pearson or Spearman correlation and scatter plots
- post-hoc subgroup analyses, clearly labeled as post-hoc
- responder analyses
- dose-response analyses, if there are multiple dose levels
- longitudinal analyses, such as mixed models for repeated measures and growth curve analyses